A print shop owner likes the idea of a Monday review of money and deadlines, but he suspects he will forget how to ask for it once setup is over.

The smb-onboard skill in Anthropic's Small Business plugin covers this at the close of onboarding. Its pass criteria require Claude to name the weekly cadence trigger phrase explicitly, meaning the exact words that start the regular review. In the example transcript the phrase is "weekly check-in". A made-up owner named Maria chooses weekly check-ins on Monday mornings, and Claude tells her: "Each Monday, just say "weekly check-in" and I'll pull your cash snapshot, flag urgent invoices, and remind you what's due that week."

In that example the owner starts the review by saying the phrase, so the print shop owner has two words to remember.